**Keeping a queue of Claude threads manageable**

The limit on parallel work with Claude in Slack is usually the reviewer. Decisions that need you are handled serially, while Claude can take on any number of threads you open. To stop the backlog from outgrowing you, give each project its own channel, review threads in batches, and mark the finished ones as closed. In Claude Tag, these habits serve a single goal: thread count matched to review rate.